**Q: I have a paused turn that I want to continue. If I count tokens for the follow-up request first, will I burn the resumption token?**

No, counting does not use the token up. The Claude API's beta `POST /v1/messages/count_tokens` endpoint accepts the optional `resumption` parameter so that you can count the request that continues a paused turn. The block that the resumption token stands for is included in the count.

There is one condition to meet. The request that you count must match the paused request in the fields that the counting endpoint accepts. Build the body from the paused request's values, add `resumption`, and count it. The token is still available afterward for the request that continues the turn.